# How to submit a plugin to Anthropic's directory from a private repository

Review of a plugin can begin before its code is public. The developer portal at claude.ai/directory/manage lets you validate and submit a plugin whose GitHub repository is private, and Anthropic's directory scans it in that state. The repository has to be public only for publishing and relisting.

The portal reads a private repository only when three conditions all hold, so take care of each one:

1. **Confirm push access.** The GitHub account you connected to claude.ai must be able to push to the repository.
2. **Install the Claude GitHub App.** The app has to be installed on the repository and connected to your Claude organization. If it isn't, you see **The Claude GitHub App can’t reach this repository** together with an **Install the Claude GitHub App** link. Follow the link, install the app, and validate again.
3. **Agree to the source upload.** The portal displays **This repository is private.** and asks you to confirm two things: the repository's source is uploaded to Anthropic for automated scanning, and Anthropic reviewers can see it.

With those in place, validate the plugin, finish the remaining steps, and select **Submit for review**.

When you are ready to publish:

1. Change the repository to public on GitHub.
2. Open the plugin's page in the developer portal and select **Check for new commits**.

Until you do, the plugin's page reads **Publishing needs a public repository**.